**Q: I'm writing types for my own MCP client from scratch. Is there a base shape that successful results have in common, or is each one completely different?**

There is a shared base. The Model Context Protocol (MCP) 2026-07-28 schema defines an interface called `Result` that lists the common result fields:

```ts
interface Result {
  _meta?: ResultMetaObject;
  resultType: string;
  [key: string]: unknown;
}
```

Three things belong in your types. The `_meta` field is optional and holds a `ResultMetaObject`, which is metadata attached to the result. The `resultType` field is a required string that tells the client how to parse the object. The index signature `[key: string]: unknown` means that a result may carry any additional keys, so your base type should stay open to extra properties. A successful `JSONRPCResultResponse` carries this object in its `result` member.